**Row integrity checks in data-consolidate**

The `data-consolidate` skill in Claude for Manufacturing runs integrity checks on every row, in code. It checks the sign of a quantity, since NetSuite writes sales order and fulfilment lines as negative while Infor M3 writes them positive. It checks for a downtime event that ends before it starts or whose duration disagrees with its own start and end. It checks for an NCR (nonconformance report) whose part or date disagrees with the production work order it cites. Each failure becomes a named value in the row's `integrity_flags`, is counted and reported, and is never fixed silently.